At an online retailer, Aisha wants every `support-` Slack channel to give Claude the same set of credentials, and attaching them to each channel is tedious. For `team-` channels she only wants Claude to show up.

One table in Claude Tag handles both. Each row of **Auto-join channels**, on the **Advanced** tab of the **Slack** page or a workspace's page, is one pattern, added with **Add pattern**. A row can also carry bundles, which belong to the organization and hold credentials. They attach in every matching channel Claude is in.

The `support-*` row gets the bundle. The `team-*` row has none and is marked **Auto-join only**. Claude joins matching public channels, when they are created or renamed, whether or not the row carries bundles. Editing a row's patterns or bundles needs an Owner of the Claude organization, so Aisha must be one or ask one.